**Q: Is Claude Platform on AWS a cut-down version of the Claude API? I rely on betas and don't want to wait for someone to port each one.**

It offers feature parity with the first-party Claude API, apart from a documented list of feature limitations. Anthropic operates both platforms, and Claude Platform on AWS uses Claude API endpoints directly. For that reason, most new features and beta headers become usable there with no separate integration step. To opt in to a beta, send the standard `anthropic-beta` header, exactly as you would against the first-party API. Since "most" leaves room for exceptions, check the feature limitations for any capability that you depend on.